**Custom connectors for self-built tools**

A custom connector is how a self-built tool with a public URL gets connected to Claude. The tool is added as a custom remote connector, so the link goes through the web, and it is then available on all Claude surfaces: web, mobile, Cowork, Claude Desktop and Claude Code. A self-built tool that runs locally is handled differently, as a desktop extension.